**I changed our Claude Desktop on 3P provider to Claude Platform on AWS in the Enterprise Admin Console and the Models settings went blank. Did I break something?**

That's expected: changing **Inference provider** clears the **Models** settings. Whichever authentication method you use, enter the settings that you still want, and update any permission policy that selects models.

Whether a model entry is mandatory depends on the method. With AWS sign-in (**Interactive sign-in**) or an AWS profile (**Cloud vendor profile**), add at least one full model ID under **Models**, such as `claude-sonnet-5-5`. A helper script is the exception, because Claude Desktop then finds the models that your workspace offers. Model IDs match those on the Claude API. Click **Save changes** when you're done.